**To hold costs down I'd like Claude Fable 5.2 doing the work and Claude Opus 5.5 giving advice through the advisor tool. Allowed?**

No, that pairing returns a 400 error. In the advisor tool, which is in beta, the executor is the model handling the request and the advisor is set by its own `model` value. A Claude Fable 5.2 executor accepts two advisor values only: `claude-fable-5-2` and `claude-mythos-5-2`.

A Claude Opus 5.5 executor is more flexible and takes several advisors, Claude Opus 5.5 and Claude Fable 5.1 included, but neither is valid once the executor is Claude Fable 5.2. Update both model values in the same change. Claude Mythos 5.2 is available only to organizations verified through Anthropic's verification programs.